Clicking "Meet the instructor" on an online cooking school launches a second tab. The site's test agent runs on `claude-opus-5`, and its developer is unsure where the surprise tab should be recorded.

It goes in two places. The browser use tool (`browser_toolset_20260801`) takes tab reports in a `browser_state` block, where `tabs` is the full inventory and `state_changes` lists the call's side effects. A tab that the call opened and that remains open at completion needs a `tab_opened` entry, and the same `tab_id` must appear in `tabs`:

```json
{
  "type": "browser_state",
  "tabs": [
    { "tab_id": "tab-1", "title": "Classes", "url": "https://example.com/classes", "active": true },
    { "tab_id": "tab-2", "title": "Instructor", "url": "https://example.com/chef" }
  ],
  "state_changes": [{ "type": "tab_opened", "tab_id": "tab-2" }]
}
```

For calls with no side effects, the field is omitted entirely. Sending `"state_changes": []` is rejected.